Grace, a product manager, added a Claude Code plugin that connects to her team's project service. It never connects, and an error mentions an address. She wonders whether she has to edit the plugin's files herself.

She doesn't. The plugin bundles an MCP server, and the **Errors** tab in `/plugin` shows `Invalid MCP server config for "<server>"` followed by `URL is unset or invalid`. This error means the server's URL uses a `${user_config.*}` option, a value the plugin's user supplies, and that option isn't set. Grace sets it from the Claude Code prompt, replacing the placeholder with the plugin's name:

```text
/plugin configure <plugin>
```

The similar wording `has an invalid MCP url` is a different case, in which the plugin's own configuration is at fault.